"How many people were asked, and how?" A communications director at a trade association hears that question whenever he shows a public opinion figure to his board. Before using an AI tool for such figures, he wants to know whether the answers will come with that backing.

The Morning Consult listing in the Claude Marketplace addresses this point. It says: "Every answer is grounded in real survey data, with sample sizes and methodology included." A sample size is the number of people surveyed, and methodology is how the survey was carried out, so these are the two details his board asks for.

The listing also claims a benefit from this grounding. It says teams are helped to make faster decisions and to get more value from data and research they already trust.